For Claude to start on a paging alert without waiting for a teammate to tag it, an on-call channel uses two things together. The alert integration puts @Claude in each alert, so the alert itself carries the tag. Claude Tag also has proactive replies switched on in that channel. The setting that does this is called Respond automatically, and while it is on, Claude Tag answers those tagged alerts with nobody on the team typing a mention.